**Code review: a setup error handler that trusts every channel ID**

This Python helper processes the parsed error body from a Claude Tag API Slack channel setup request. The API is in beta and is limited to Claude Enterprise organizations.

```python
def channel_to_keep(body):
    return body["error"]["details"]["slack_channel_id"]
```

**What the author got right.** Setup is a two-step operation: the channel is set up first, and its settings are applied second. A channel setup error means that only the first step went through, and `error.details.slack_channel_id` holds the new channel's ID.

**Issue 1: the conflict case.** With `slack_channel_set_up_settings_conflict` (status `409`), a competing change ran during the request and might have removed or replaced the channel. The ID is therefore unreliable. No setting was stored, apart from the reply mode exception, and the remedy is to send setup again if it is still wanted. The message may read "the settings changed while this request ran; read them again and retry", "the place was removed while this request ran; read it again and retry", or "the channel changed while this request ran". Branch on the code, which is the same for all three.

**Issue 2: existing channels.** When the channel was set up earlier, the request is treated as an update and fails with an update's errors. A refused request leaves the stored values in place, apart from the reply mode exception following a `409`. The helper should not assume that it is looking at a setup error.

```python
KEEP = {
    "slack_channel_set_up_settings_refused",
    "slack_channel_set_up_environment_not_found",
}

def channel_to_keep(body):
    details = body["error"].get("details", {})
    if details.get("error_code") in KEEP:
        return details["slack_channel_id"]
    return None
```

The revision keeps an ID only for the two codes under which the channel stays set up.